# Troubleshooting stdin documents in the `ant` CLI

A stdin document is a JSON or YAML request body passed on standard input to `ant`, the command-line tool for the Claude API. These entries cover the ways such a body can differ from what you meant to send.

**The request went out without the body, and nothing warned you.** Look for a pipe from another command. When the document shows up too late, the CLI can send the request without it. Write the output to a file first, then redirect it. For the beta agents resource:

```bash
ant beta:agents create < body.json
```

**A field has a different value from the one in the document.** Check the flags. The CLI merges the document with the command line, and flags take precedence.

**You can't find a flag for a nested field.** Put the field in the document. Every field there is sent, whether or not a flag matches it.

**Text containing `$` was altered in a heredoc.** The shell expanded it as a variable. Quote the delimiter to turn expansion off:

```bash
ant beta:agents create <<'YAML'
name: Research Agent
model: claude-opus-5-6
system: |
  Quote amounts exactly, such as $50.
YAML
```

**A value such as `@username` was treated as a file reference.** A leading `@` tells the CLI to read a file. Escape it according to the quotes in the document itself, ignoring the shell's quotes:

| Quoting in the document | Write |
| --- | --- |
| Double quotes (YAML or JSON) | `"\\@username"` |
| Single quotes or none (YAML) | `\@username` |

Structured flag values such as `--message` follow the same escape rule.